**`sudo apt install gnome-keyring` for Claude Desktop**

`sudo apt install gnome-keyring` installs GNOME Keyring, which gives Claude Desktop on Linux (beta) a keyring in which to save your sign-in. It applies to desktops other than KDE Plasma that have no keyring installed. That situation arises when the app was installed with `--no-install-recommends`, or on a minimal image that skips recommended packages, because apt then didn't install a keyring.

```bash
sudo apt install gnome-keyring
```